**Since Small Business plugin setup links two tools, I take it the first real run waits until both are connected?**

It doesn't wait. The `smb-onboard` checklist in Anthropic's Small Business plugin runs the prove-value recipe, the first real run that demonstrates the plugin, immediately after the first connector is live, with the explicit instruction "do not wait for the second." One other case moves the recipe even earlier: if connectors are already active when the session starts, Claude runs the recipe matched to the owner's primary headache before beginning the seven-question onboarding interview.